A cache breakpoint, the point in a Claude API request marked with `cache_control` for prompt caching, is subject to a minimum length. If the content up to that breakpoint is under the minimum, the breakpoint writes nothing to the cache. For example, a breakpoint on the last tool stores nothing when the tools alone are too short, since tools come first in the cache order.